**Briefing: TRES Finance schema details behind tres-recon-gaps**

The tres-recon-gaps skill in the TRES Finance plugin for Claude Code keeps a list of schema facts that it marks as verified. They concern which query to trust and which GraphQL types to pass.

**Queries.** The `reconciliation` query accepts an `endDate` parameter and returns `gap` (calculated balance minus historical balance) along with basic balance fields. The `assetBalance` query returns `historicalBalance`, `reconciliation` and `fiatValue { value, unitPrice }`, and the skill prefers it for enriched data. Its `reconciliation` field equals `gap` and is the more reliable choice if `gap` times out on a large dataset. When filtering `assetBalance` by id, `id_In` expects `[String]`, not `[ID]`.

**Wallet ids.** In `createPlug`, the mutation for a one-time plug, `belongsToId` is `ID!` and receives `belongsTo.id` directly, while `thirdPartyIdentifier` receives the wallet address from `belongsTo.identifier`. In `createReconciliationGapFillRule`, the mutation for an auto gap-fill rule, `internalAccountId` is `Int!`, so the value sent is `parseInt(belongsTo.id)`.

**Asset ids.** Both mutations receive `asset.key` as `assetId`, typed `ID!` for the plug and `String!` for the rule. The plug also needs `assetIdentifier`, taken from `asset.identifier`, or `"native"` for native assets such as ETH and AVAX.

**Enums.** The plug's `platform` comes from `asset.platform`; Platform values include `ETHEREUM`, `BASE`, `ARBITRUM`, `OPTIMISM`, `POLYGON`, `AVAX`, `AVALANCHE_P_CHAIN`, `MANTRA` and others. The rule's `interval` is an `Interval!` enum of `DAILY`, `WEEKLY` or `MONTHLY`. The rule also requires `name` (String!), `startDate` and `endDate` (both Date!), and returns `success`, `message` and `ruleId`.